Dana has just inherited her nonprofit's Brevo account from a colleague who left. Years of settings, campaigns and automated messages have piled up, and with only a few hours a week she needs to know what to repair first.

The `brevo-account-audit` skill is built for that ordering problem. It is one of the 12 skills in Brevo Skills – Automations.app, a plugin in the Claude marketplace. As its listing describes it, the skill audits two things, Brevo settings and aggregate reports, and uses them to prioritize fixes in five areas: consent, sender authentication, campaigns, automation and transactional email. Because the purpose of the audit is prioritization, it suits someone like Dana who cannot tackle every area at once. She adds the plugin through the "Add to Claude" button on its marketplace page, which brings the audit skill with it.